**My MCP server generates skill text on the fly, so the hashes keep changing. What do I put in the listing?**

Use the string `"dynamic"`. When content is generated so that stable digests cannot be published, the Model Context Protocol (MCP) Skills Extension proposal (SEP-2640, Final status, created 2026-04-23) says the server MUST set this in place of the usual array of files:

```json
"resources": "dynamic"
```

The explicit marker lets a host tell a deliberately unverifiable Agent Skill from a malformed entry. Leaving `resources` out makes the entry invalid, and hosts MUST NOT load it.

A dynamic skill offers no content integrity and cannot be content-bound, meaning there is no fixed file set for a user's approval to bind to. Hosts MAY decline to load such skills, and server authors SHOULD expect that some hosts will.